Every month Héctor, a high school music teacher, deletes the same stores' sale announcements from Gmail, and within weeks they are back. Deleting removes the old messages but does nothing about the next batch.

Claude in Chrome, the browser extension that works in his logged-in Gmail session, can be asked to unsubscribe from such senders instead of only deleting their mail. After it has scanned his inbox and listed promotional emails by sender with counts, Héctor can use those counts to set a cutoff:

```
For the retailers with more than 15 emails, go through and unsubscribe me instead of just deleting. I don't want to continue receiving these messages.
```

This follow-up suits senders that keep filling an inbox, because it deals with future mailings as well as the current backlog.